**The Audience setting on the OAuth consent screen**

**Audience** is where the administrator selects a user type while configuring the OAuth consent screen for Claude Desktop's in-app Google sign-in (19.28495.1 or later) to Claude Models on Google Cloud (Anthropic managed). The consent screen is configured in the Google Cloud project that's set up for the service. Select **Internal** if the project belongs to the same Google organization as the users. Otherwise select **External** and add every user under **Test users**; a test user's sign-in expires after seven days.